**Covering several GitLab groups with one credential in Claude Tag**

Claude Tag's GitLab connector stores only one token, so an admin whose work spans several GitLab groups needs a single identity that belongs to all of them. Creating a dedicated service account in GitLab, adding it to each group, and using that account's personal access token achieves this, and it is the recommended setup. If the need is limited to one project or one group, a project or group access token is a working alternative.